**`maxRetries` in the Claude API PHP SDK**

`maxRetries` controls how many times the Claude API PHP SDK retries a request, and its default is 2. It is an array key inside `requestOptions:`, not a constructor parameter: `new Client()` (the class `Anthropic\Client`) accepts no `maxRetries:` argument. Timeouts follow the same pattern, since the constructor has no `timeout:` argument either and that setting also lives among the request options, although the SDK does not enforce `'timeout'`.

```php
use Anthropic\Client;

$client = new Client(requestOptions: [
    'maxRetries' => 2,  // the default
]);
```